**Choosing `send-payment-reminder-to-acme` over `send-email`**

Suppose a user of the Claude Agent SDK's email-agent demo (anthropics/claude-agent-sdk-demos) chases overdue invoices from ACME Corp. A developer writing the action template, the reusable definition behind a clickable chat button, could build a general `send-email` or a narrow `send-payment-reminder-to-acme`. The demo's Actions Specification (v2) favors the narrow one, since templates should reflect the particular vendors, customers, processes and workflows of the person using them. It calls this practice user-specific templates.